**Design note: waiting and stopping rules for a plugin release pipeline**

This pipeline publishes through the Claude Platform Plugins API. Repeated uploads can store duplicate versions, so each loop has an explicit stopping rule.

**One request per call.** The uploading SDK client sets `max_retries` to `0` (`maxRetries` in TypeScript and PHP, `.maxRetries()` in Java, `MaxRetries` in C#, `option.WithMaxRetries()` in Go). The pipeline avoids the `ant` CLI for uploads, because its retries cannot be switched off.

**Upload responses.** With one request per call, `400`, `401`, `403` and `413` stored nothing and fail the run until the cause is fixed. A `429` also stored nothing, so the pipeline resends after `retry-after`. A `503` carrying `error_code: "registration_pending"` did store the files. Other `5xx` responses, or silence, trigger a check of what was stored.

**Registration loop.** `registration_pending` signals unfinished registration of the version's skills with claude.ai, and it arises only while the plugin is unpinned. If the repeat upload returns it too, `x-should-retry` decides. On `true`, the pipeline waits for `retry-after` and uploads again within our own cap, as each try adds a version. On `false`, it halts and we send support the `request_id`. Setting `served_version_id` to an earlier working version re-registers its skills but pins the plugin for good.

**Scan loop.** While content scan results are unavailable, all scanned versions read `scan_unavailable` (hyphenated under the `ce-plugins-2026-09-01` beta), even `completed` ones. The pipeline re-reads after a few minutes, then lists versions, acting on any changed result. Another scanned version with a different result shows that this scan could not run, so a new one is needed. Otherwise it uploads nothing and checks again. At our 1 hour limit, we get a new scan if no version ever had `pass` or `warn`, and otherwise try later.